`/connect` handles tool connections in Unpaid Intern, a plugin on the Claude marketplace. The listing gives the command three uses. It connects another work tool, it picks up where setup left off, or it fixes a tool that won't connect. The plugin's live reads of tools such as mail, chat, calendar and tracker are optional.